**Real outcome or early ending: choosing after an interruption**

After a cancellation or a shutdown interrupts an async tool call, the first question is whether the true result can still be obtained. If it can, the application sends that result to Claude. If it can't, leaving the call alone is allowed, since the Claude API sets no requirement that calls end. It is risky, though: the last result continues to say `running`, and on a later request Claude may wait for output that never comes. The way to close such a call is a `failed` result.